**Measured prices for system prompt edits do not prove the edit is allowed**

Four models can answer with a 400 error on the Claude API when a request edits the system prompt and also sends an earlier thinking block back: Claude Fable 5.1, Claude Opus 5.5, Claude Sonnet 5.5, and Claude Haiku 5.5. Anthropic's October 2026 cache tests nonetheless recorded prices for such edits, because the API let the failing thinking blocks through on those requests. The setting involved, `prefix_mismatch_behavior`, had been left unset in those tests.